The Domain Reference File Template, shipped with the data-context-extractor skill in Anthropic's Data Analyst plugin, is written in Markdown and filled with bracketed placeholders such as `[DOMAIN_NAME]` and `[TABLE_1_NAME]`. Its top-level headings run in this order:

```markdown
# [DOMAIN_NAME] Tables
## Quick Reference
## Key Tables
## Key Metrics
## Sample Queries
## Common Gotchas
## Related Dashboards (if applicable)
```

The last heading is included only when it applies to the data domain being documented, such as revenue or users.